**Is there a Claude plugin that can tell me what a European law said at some earlier point, or do they only give the current text?**

VeriActa is meant for that. It is a plugin listed in the Claude marketplace at claude.com/marketplace/plugins/veriacta, and its listing describes it as "Official EU and national law for AI assistants: cited provisions as in force on any date." In plain terms, the listing says VeriActa supplies legal provisions together with their citations, in the version that applied on a given date, so it is not limited to today's wording. Its stated scope has two levels: the law of the European Union and national law. The marketplace page for VeriActa has an "Add to Claude" link.